# Decision Guide: Which Managed Agents Session Call Do You Need?

Claude Managed Agents sessions are handled in the TypeScript SDK through the beta namespace `client.beta.sessions`, while the files tied to a session are handled through `client.beta.files`. Match the need to the call.

| Need | Call |
|---|---|
| Check one session's state or consumption | `client.beta.sessions.retrieve(sessionId)` |
| See your sessions | `client.beta.sessions.list()` |
| Archive a session | `client.beta.sessions.archive(sessionId)` |
| Delete a session | `client.beta.sessions.delete(sessionId)` |
| Supply an input file | `client.beta.files.upload`, then `resources` in `client.beta.sessions.create` |

**When you hold a session ID and want details,** retrieve it. The returned object includes `status` and `usage`.

```typescript
const session = await client.beta.sessions.retrieve("sesn_011CZxAbc123Def456");
console.log(session.status, session.usage);
```

**When you are managing sessions,** listing needs no argument, whereas archiving and deleting are separate methods that each take the ID string directly.

```typescript
const sessions = await client.beta.sessions.list();
await client.beta.sessions.archive("sesn_011CZxAbc123Def456");
await client.beta.sessions.delete("sesn_011CZxAbc123Def456");
```

**When the agent has to work on your data,** start with the Files API. An upload comes before session creation, since the session refers to the file by the ID that the upload returns:

```typescript
const file = await client.beta.files.upload({ file: fs.createReadStream("data.csv") });
```

Then include `resources: [{ type: "file", file_id: file.id, mount_path: "/data.csv" }]` in the create call, next to `agent`, `environment_id` and `async_tools: { type: "enabled" }`. The `mount_path` value sets the location at which the uploaded file is mounted in the session.